On a catering marketplace, a menu link pops open in a second page while an event-planning agent stays on the first. Unless your executor says so, Claude would need a `list_tabs` call to find the new page.

The browser use tool (`browser_toolset_20260801`) lets you report it on the click's own `tool_result`. Return the acknowledgment text and a `browser_state` block that lists every tab, marks the one your executor left active, and names the newcomer in a `tab_opened` entry under `state_changes`:

```json
{
  "type": "tool_result",
  "tool_use_id": "toolu_01EgTXj1FjE2FCTt2zNFWLao",
  "toolset_name": "browser",
  "content": [
    { "type": "text", "text": "Clicked element ref_5." },
    {
      "type": "browser_state",
      "tabs": [
        {
          "tab_id": "tab-1",
          "title": "Caterers",
          "url": "https://example.com/caterers",
          "active": true
        },
        { "tab_id": "tab-2", "title": "Menu", "url": "https://example.com/menu" }
      ],
      "state_changes": [{ "type": "tab_opened", "tab_id": "tab-2" }]
    }
  ]
}
```

The Claude API gives Claude `Clicked element ref_5.` followed by a Tab Context footer listing both tabs.